Three Linear authorization problems each leave their own message in the Linear × Claude Managed Agents bridge. A mismatch between `BASE_URL` (the bridge's public URL) and the Linear app's callback URL is the usual reason for "Linear rejected the install" after approval, with Linear's response recorded in the server log. A wrong `LINEAR_CLIENT_SECRET` produces `invalid_client`. A workspace that has uninstalled the app makes Linear answer `invalid_grant`, which calls for a reinstall at `/oauth/authorize` and is logged as `Linear refused to refresh the token for org …`.